The `sampling` capability tells a Model Context Protocol (MCP) server that the client supports sampling, meaning it can obtain language model generations on the server's behalf. In protocol version `2026-07-28`, which also deprecates Sampling, a supporting client **MUST** declare it in `_meta.io.modelcontextprotocol/clientCapabilities` on each request. Basic sampling is declared with an empty object:

```json
{
  "_meta": {
    "io.modelcontextprotocol/clientCapabilities": {
      "sampling": {}
    }
  }
}
```